**Same one-line prompt, bigger `MaxTokens`, and now it errors. Why?**

*All I changed in my Go program was the token cap. The question is tiny, so the answer would be quick!*

The check is based on `MaxTokens`, the value you raised. Before the Anthropic Go SDK sends a non-streaming Messages request, it uses `MaxTokens` to estimate how long the request could take. If that estimate is over 10 minutes, the SDK stops there: nothing is sent to the Claude API, and your call returns this error:

```
streaming is required for operations that may take longer than 10 minutes
```

You have two ways around it. The recommended one is to call `client.Messages.NewStreaming()`. The other is to pass a non-zero `option.WithRequestTimeout()` to the client or the request, long enough for the response.